For images, the Claude Compliance API's file content endpoint makes no promise of returning the exact upload. The endpoint streams the content that claude.ai stored for a file in a Claude Enterprise organization, and an image can be served as a processed copy rather than the bytes the user originally sent. The file's `size_bytes` and `md5` fields follow the stored content as well, so they describe what is served and not what was uploaded.